**Typing `jj` for Escape in Claude Code's vim mode**

Two changes shaped how vim-style keys work in Claude Code's vim mode. In version 2.1.211, the substitute commands `s` for a character and `S` for a line began working in NORMAL mode, as they do in vim. Earlier, version 2.1.208 let a two-key sequence typed in insert mode, for example `jj`, stand in for Escape. That mapping is configured through the setting `vimInsertModeRemaps`.